**Can I override a score in the hillclimb report by setting it on the variant, without touching the per-example rows?**

No. The `metrics` map on a `Variant` in a `hillclimb/v2` `state.json` is not an override mechanism. Its type is `{ [metric_id]: number }`, and it exists only for summary-only metrics, meaning those with no scores in `examples[].results`. For any metric that does appear in those rows, the report UI derives the number from the rows and ignores the value on the variant. Suppose `correct` is graded per example and `coverage` is not:

```json
{ "id": "v1", "metrics": { "correct": 0.9, "coverage": 0.72 } }
```

Here `coverage` is a valid use of the map, and the `correct` entry has no effect.